**Is it safe to install a Claude Skill I found online?**

*Skills are just text instructions, right? So grabbing one from a stranger's site should be harmless.*

That assumption is wrong. A Skill is a folder of instructions, scripts, and resources, which means it can include executable code. For that reason, install custom Skills in Claude only from sources you trust. Whenever a custom Skill comes from an external source, review its contents before you use it so that you understand what it does. Anthropic's built-in Skills are in a different position, because Anthropic tests and maintains them. A Skill from an unknown site isn't from a trusted source, so don't install it.